**Q: Per-item scores from two variants are sitting in a spreadsheet. What's the cheapest sanity check on the eval itself? Both variants call the Claude API.**

If one model or prompt variant is clearly stronger than the other, filter for the rows where the weaker one scored higher. These inverted items serve as a smoke test, a quick check that exposes faults in the eval. An inversion of this kind comes far more often from a bug in the case or in the grader (the scoring logic) than from the weaker variant really being better. Read those rows closely: the prompt, the reference answer, both outputs and the grader's verdict. A few may turn out to be real, so inspect them before changing anything.